A software engineer new to a genomics team has a combined object with expression and accessibility counts, both saved in a layer named `counts`. He has to tell the model where each piece of data lives before he can train anything.

The setup call comes from the MultiVI reference in the scvi-tools skill of Anthropic's bio-research plugin. MultiVI is a joint RNA and ATAC model, and `mdata` is a MuData object with modalities named `rna` and `atac`.

```python
scvi.model.MULTIVI.setup_mudata(
    mdata,
    rna_layer="counts",
    atac_layer="counts",
    batch_key="batch",  # Optional
    modalities={
        "rna_layer": "rna",
        "batch_key": "rna",
        "atac_layer": "atac"
    }
)
```

Both `rna_layer` and `atac_layer` point at `"counts"`. The `modalities` dictionary pairs `rna_layer` and `batch_key` with the `rna` modality and `atac_layer` with the `atac` modality. The reference marks `batch_key` as optional.